**If Claude's message threads store the conversation, can I finally drop my own history table? I'd add error recovery later if it turns out to matter.**

Keep the table, and write the recovery now. Message threads (beta, Messages API) are short-lived, best-effort storage, and your application remains the source of truth. Save every message yourself, Claude's replies included.

No response tells you whether the API stored that turn. You find out that a thread can't be continued when a continue request returns `thread_not_found`. At that point the fix is a replay, which means sending the full conversation from your copy in a new create request. Without your own history there's nothing to replay, because the API offers no way to read a message thread.